**Choosing which Claude organization runs Claude Approvals**

When several Claude organizations are connected to one GitHub account, the approval check can go missing from a pull request. The remedy takes two steps. First, an Owner or Claude Ship admin of the organization meant to run Claude Approvals clicks **Connect** beside the repository's GitHub organization, on **Organization settings > Claude Ship** at claude.ai/admin-settings/claude-ship. Second, someone pushes a commit. You can recognize this situation by Claude's comment "More than one Claude organization is connected to this GitHub account".